**While test-running my Agent Skill, is it useful to note which files Claude opens?**

*I've only been checking final results so far, and I restructure based on what feels right.*

Yes, because changes to a Skill should come from observed use and not from assumptions. Two patterns in file access are informative.

The first is order. When Claude reads files in a sequence you didn't anticipate, your structure might be less intuitive than you believed.

The second is repetition. If Claude returns to the same file again and again, consider whether that content belongs in the main `SKILL.md`, the Skill's primary instruction file, instead of in a separate one.

Neither pattern proves a flaw, but each gives you an observed reason for the next revision.